**Some rows in my Claude eval export have blank token usage. Can I average the rest and report that as the arm's cost?**

Not as evidence. In a cost-reduction search for a Claude app, a result counts only when it comes with wiring receipts, meaning proof that the measurement was hooked up correctly. One of those receipts is confirmation that the usage fields are present for every case, so an arm with blank rows fails the check regardless of how plausible the average looks. Find out why the fields are missing. If the surface you run the eval on doesn't report usage, move the eval to a surface that does, rerun the arm, and confirm case by case that the fields are populated before quoting a cost.